**Q: How does the k12-lesson-differentiation skill deal with the wrong ideas students bring into a science lesson?**

Two required elements address them in Anthropic's `k12-lesson-differentiation` skill. The first is per-level misconception notes. These give common science misconceptions at each level, a conferring move for the teacher, and a signal for small group. They appear as an inline callout within each tiered activity block, limited to 2 sentences per level. The second is the sensemaking conflict prompt, which explicitly surfaces the tension between a student's prior conception and what the student observes. That prompt is embedded in the Investigation or in the CER task, where students write a claim supported by evidence.